The Nimbus Land plugin for Claude carries eight monitoring tools covering errors, traces, incidents and traffic. Errors have `get_error` and `list_errors`, traces have `get_trace` and `list_traces`, and incidents have `list_incidents`. The remaining three are `get_analytics`, `get_traffic` and `get_browser_vitals`. Nimbus Land is app hosting on servers in Canada, listed in the Claude marketplace.